A nightly job raises two questions: what launches it, and how do you learn that its state has changed? In Claude Managed Agents, an agent can be run on a cron schedule so that it starts its own sessions, which is what scheduled deployments provide. Your HTTPS endpoint can also be notified when events occur in your Managed Agents resources, for instance when a session's status changes. Those notifications are webhooks.